Filming on a TV series pauses between seasons, and the production company's developer wants Claude out of the show's Slack channels until shooting resumes. Her idea is to take each channel off the list now and put it back in spring, expecting Claude to pick up where it left off.

That plan would lose data. These channels use Claude Tag, which is Claude working as a teammate in Slack, and her script uses the Claude Tag API, a beta for Claude Enterprise organizations. Removing a channel from Claude Tag deletes the channel's sessions and its memory, and the removal can't be undone.

Removal therefore suits only channels whose sessions and memory nobody will need again. Whether Claude is on in a channel is a setting named `enabled`, and a channel whose `enabled` value is `null` inherits it. She should review that setting before removing anything.